Tamar Mitchell manages a touring string quartet and has a gap to fill: three nights in a city with no accommodation yet, no flight in, and a free afternoon. She also cannot remember which earlier trip held the venue's address.

Both jobs fit the Tineo plugin for Claude. Tineo is a travel-planning service that keeps plans in a shared itinerary, and once it is connected, Claude can search flights, hotels, Airbnb stays, restaurants and things to do. It can also find details across her trips and travel documents, which is how she would track down the old address without opening each trip. A Tineo account is required. If she adds a promising hotel to the itinerary, that only updates Tineo: no reservation is made with the provider and her card is not charged.